Suppose an onboarding script for Enterprise Frontier Safeguards (EFS) on Amazon Bedrock links an end customer's project to their user profile and goes straight on to save the S3 bucket and KMS key on that project. AWS may not have received Anthropic's approval by then, and the save is refused. The script can recognize this case by the `ConflictException` that `aws bedrock put-project-data-retention-storage` returns, and it should retry the command a few minutes later.